Somebody hard-coded a one-minute sleep into a greeting-card verse generator. Whenever a sped-up request to Claude Opus 5.5 gets rate limited, the customer stares at a spinner for sixty seconds, on the theory that the quota refills only when a new minute starts.

Fast mode (`speed: "fast"`) doesn't refill that way. Its rate limits use continuous token replenishment, so the delay after a `429` error is typically short. The API states the delay in the response's `retry-after` header, which says when capacity is available.

The Anthropic SDK already uses that header. It retries fast mode `429` errors automatically, up to two times by default, and before each retry it waits for the `retry-after` delay. The request succeeds once capacity is available. The card shop can delete its fixed sleep and let the SDK time each attempt from the server's value.